**Q: I updated Claude Desktop in late November 2026 on a laptop that was offline afterward, and an extension written in Python wouldn't start. It worked fine the day before! Did I break something?**

Probably not. Claude Desktop v7.37095.0 (2026-11-24) changed Python desktop extensions to keep their packages and their downloaded Python in Claude's data folder. Because of that move, the app downloaded these files again after the update.

A computer that can't reach a package index or Python downloads can fail to install, reinstall or start a Python desktop extension, and the failure can last until the computer reaches them. Connect the laptop to a network where both the package index and the Python downloads are reachable, so that Claude Desktop can fetch the files again.